**Q: So I've got a hidden share window set up in my Zoom Meeting SDK for Windows Custom UI app, and someone just started presenting. How do I find out, and what makes their screen actually appear?**

The start of sharing reaches you through `onSharingSourceNotification`. At that point, the partner-built Zoom plugin in anthropics/knowledge-work-plugins makes three calls on the share render, the separate SDK child window that displays screen shares:

```cpp
// When sharing starts (via onSharingSourceNotification):
pShareRender->SetShareSourceID(shareSourceID);
pShareRender->Show();
pShareRender->SetViewMode(CSM_FULLFILL); // or CSM_LETTER_BOX
```

`SetShareSourceID(shareSourceID)` sets the share source on the render, `Show()` makes the previously hidden window visible, and `SetViewMode()` selects the view mode. The example uses `CSM_FULLFILL` and names `CSM_LETTER_BOX` as the alternative.